**Can I pull our organization's Academy enrollments with Anthropic's Go SDK? And can I add or remove enrollments with it too?**

You can list them, but that is the extent of it. `List` is the only method that anthropic-sdk-go offers on Academy enrollments, so there is no method under `client.Organization.Academy.Enrollments` to create, update or delete one.

```go
// query is an anthropic.OrganizationAcademyEnrollmentListParams
page, err := client.Organization.Academy.Enrollments.List(ctx, query)
```

The call takes a context and an `anthropic.OrganizationAcademyEnrollmentListParams` value, with no ID argument. It sends GET /v1/organizations/academy/enrollments and returns a `*pagination.PageCursor[anthropic.AcademyEnrollment]` together with an error, so each item in the page is an `anthropic.AcademyEnrollment`.